**I'm parsing `decision.json` from Anthropic's prior authorization skill. I figured every record has an auth number, so I made it a required string. Is that safe?**

That isn't safe, because `auth_number` can be null. In the Prior Authorization Review Skill from the anthropics/healthcare repository, the `decision` object in `waypoints/decision.json` follows this template:

```json
"decision": {
  "outcome": "APPROVED/DENIED/PENDING",
  "auth_number": "PA-YYYYMMDD-XXXXX" or null,
  "valid_from": "YYYY-MM-DD" or null,
  "valid_through": "YYYY-MM-DD" or null,
  "limitations": [...] or null,
  "override_applied": true/false
}
```

The skill generates an authorization number for approved requests, in the format PA-YYYYMMDD-XXXXX. The validity dates `valid_from` and `valid_through` use YYYY-MM-DD and may also be null, as may the `limitations` list. `outcome` takes APPROVED, DENIED or PENDING, and `override_applied` is true or false.